An agent that Hannah maintains for a logistics firm works through long jobs with many tool calls. Now and then a turn stalls while the history gets condensed, unrelated lookups run one after another, and tiny requests bounce back and forth.

These symptoms belong to agent loop efficiency, one of the latency levers in the Claude Cookbook notebook "Latency Optimization on the Claude API". The lever concerns how the loop around the model is organized, and it offers three moves. Hannah can compact in the background, so that no turn waits on compaction. She can hand independent work, like those unrelated lookups, to subagents. She can also make fewer round trips. The notebook tests levers like this one on a real eval, so she can check that accuracy holds as the loop gets faster.